The `body` argument of `invoke_model` in `boto3` is the JSON string that carries a request to a finetuned Claude model on Amazon Bedrock. The August 2024 Claude Cookbook tutorial for Claude 3 Haiku builds it in Python with four fields: `anthropic_version` set to `"bedrock-2023-05-31"`, plus `max_tokens`, `system` and `messages`.

```python
body = json.dumps(
    {
        "anthropic_version": "bedrock-2023-05-31",
        "max_tokens": 1000,
        "system": "JSON Mode: Enabled",
        "messages": [
            {
                "role": "user",
                "content": [{"type": "text", "text": "What is a large language model?"}],
            }
        ],
    }
)
```